The request never gets as far as a running agent. A solar installer on Claude Platform on AWS tries to start a session for its site-planning assistant, with saved notes on past roof layouts attached and commands executing on the installer's servers, and the create call is refused.

The notes are a Claude Managed Agents memory store, and the servers are a `self_hosted` environment. On Claude Platform on AWS, that pairing is not allowed: a session that attaches a memory store on a self-hosted environment is rejected at session create, so adjusting the worker won't help.

The installer can keep the self-hosted environment and create sessions without the store, or keep the store and use a `cloud` environment, where Anthropic runs the container. Cloud sessions attach memory stores as usual on AWS. They do so on Claude Models on Google Cloud (Anthropic managed) too, where self-hosted sessions likewise lack memory support.